**Acting on a single work item in the Claude API's beta Environments API**

The Claude API's beta Environments API places work items under the environment they belong to. An environment is identified by `{environment_id}` and a work item by `{work_id}`, and three of the POST endpoints that take both identifiers are Update Work Item, Stop Work and Record Heartbeat.

Update Work Item uses the item's path with nothing after it, and it updates the work item's metadata with merge semantics.

```
POST /v1/environments/{environment_id}/work/{work_id}
```

Stop Work adds `/stop` to that path. A request to it stops the work item by initiating a shutdown, which is either graceful or forced.

```
POST /v1/environments/{environment_id}/work/{work_id}/stop
```

Record Heartbeat adds `/heartbeat` instead.

```
POST /v1/environments/{environment_id}/work/{work_id}/heartbeat
```

The heartbeat endpoint carries a note about who calls it. The SDKs and CLI provide a pre-built environment worker for orchestrating sessions with self-hosted sandbox environments, and that worker calls Record Heartbeat automatically. Developers do not need to invoke it directly, and the API reference includes it only as a reference.

Because these three endpoints share the POST method and the same path up to `{work_id}`, the ending of the URL decides the operation. No suffix means a metadata update, `/stop` begins a graceful or forced shutdown, and `/heartbeat` records a heartbeat.